**Does every call under `/users/` in the Zoom Users API need a user ID? I want to check an email address and maybe get an overall summary.**

Several need none. The Zoom plugin's Users API reference, in Anthropic's knowledge-work-plugins repository, lists these endpoints with no user ID in the path:

- GET `/users/email` checks a user email (operation ID `userEmail`).
- GET `/users/vanity_name` checks a user's PM room (`userVanityName`).
- GET `/users/summary` gets the user summary (`userSummary`).
- POST `/users/features` bulk-updates features for users (`bulkUpdateFeature`).

For your two tasks, the email check is `/users/email` and the summary is `/users/summary`. Both are GET requests, and `/users/features` is the only POST among the four.